**What belongs in the Workflow tool's description for an orchestration mode?**

*I've always kept Claude API tool descriptions to one line about what the tool does. Is that enough for a subagent fan-out tool?*

Not for this pattern. In Anthropic's orchestration mode example, where a session switch makes parallel subagent work the default, the Workflow tool's description holds the actual behavioral contract, and the reminders that toggle the mode simply refer to it. Four things go in:

- The opt-in rule that governs when the tool may be used.
- The standing consent, meaning permission to run workflows unasked while the mode is on.
- Granularity guidance for deciding how large the fan-out should be.
- Quality patterns the model can draw on: a verification wave, a completeness critic, and multiphase sequencing.